**The `Required flag` error and missed stdin bodies in `ant`**

A `Required flag` error from Anthropic's `ant` CLI for the Claude API is the usual result when `ant` misses a request body on stdin and a required field is absent as a consequence. A miss happens when nothing arrives on stdin within the 10 ms that `ant` waits, for example with `cmd | ant ...`. If no required field is missing, there is no error: `ant` sends the request without the body and prints no warning. A successful response therefore doesn't prove that the body arrived.